**We're on Claude Platform with our own S3 bucket as storage. The Activity Feed shows no `anthropic_access` events. Does that cover the bucket?**

It doesn't. On Claude Platform, Access Transparency (the record of Anthropic personnel viewing your data) currently has no record for data in customer-owned storage, so an empty result tells you nothing about that bucket either way. With customer-owned storage under Enterprise Frontier Safeguards, Anthropic's systems write your Sealed Safety Data to the bucket and read it back to run automated safety monitoring. For an Amazon S3 bucket, look at AWS CloudTrail in your own AWS account, which records Anthropic's calls to the bucket.